With two hours left in a hackathon, a student building a birdwatching trip planner wants the smallest possible saved assistant now, with room to add detail afterward.

An agent in Claude Managed Agents (beta) is a reusable, versioned configuration, and only two of its fields are required: `name`, a human-readable name, and `model`, the Claude model that powers it. In Python, with an SDK client already set up:

```python
agent = client.beta.agents.create(
    name="Birding Planner",
    model="claude-opus-5-6",
)
```

Seven more fields can be filled in as the project grows. `system` holds the system prompt, `tools` lists available tools, `mcp_servers` lists MCP servers, `skills` adds domain-specific context, and `multiagent` lets the agent hand work to other agents. The last two are descriptive: `description` says what the agent does, and `metadata` takes arbitrary key-value pairs for the developer's own tracking, such as a team name.